Questions that chain facts across documents get traceable answers when `claude-sonnet-5-5` receives a slice of a knowledge graph as text and is told to cite the edges it relied on. The answer rests on extracted relations instead of pretrained knowledge, which on a private corpus is the only approach that works. Central entities also receive profiles merged from all documents naming them, including key facts that can be traced and structured time ranges. In the Claude Cookbook knowledge graph guide these two stages are querying and summarization.